**Treat each late result on a thread as a request that may fail**

Even a message thread that answered a moment ago can reject the next async tool result with a 404 error. In the Claude Messages API, some threads refuse late results entirely, with nothing but the failed continue request to reveal it. Code that delivers late results on a thread needs a failure path on every send. The error code to catch is `thread_not_found`.